**Q: `sudo mkdir -p /mnt/memory` won't work on my Mac even with sudo. How is a self-hosted Claude Managed Agents worker supposed to mount memory stores there?**

The root volume on macOS is read-only, so `mkdir` can't create `/mnt`. The workaround has two parts, and both need administrator rights:

1. Create `/System/Volumes/Data/mnt/memory` on the data volume, which is writable.
2. Add a line to `/etc/synthetic.conf` so that macOS creates `/mnt` as a symbolic link to `/System/Volumes/Data/mnt`.

With the link in place, `/mnt/memory` resolves to the directory on the data volume. Anthropic has tested this setup on macOS 26.7.1 with the `ant` CLI worker. Memory stores in self-hosted sandboxes are in beta on the Claude API.